Claude Opus 4.6 reads text and images and writes text, working within a context window of 1M tokens. Two dates describe what it knows. Its reliable knowledge cutoff, the date through which its knowledge is most extensive and reliable, is May 2025. Its training data cutoff falls three months later, in August 2025, so the two values should not be treated as one.